**Why a look-alike key has less reach**

A university system's IT developer has an older secret from claude.ai that still reads every campus organization under the parent. She intends to make a twin on the same screen and expects identical coverage.

The twin would cover less. Existing Admin API keys from claude.ai or the Claude Console that work across all organizations keep that access, which explains why the older key still reads every campus. A key newly created in claude.ai is for your organization only.

She has two routes. If the parent organization is enrolled in Centralized Management and includes a Claude Enterprise organization, the replacement is created on the API keys page of admin.claude.com, under **Identity and access**. Otherwise, each campus organization needs its own key. On either route, she deletes the old key only after the program's calls succeed with the replacement.